Identifiers, details, and references, but no prompt or response text: that describes one of the records in Anthropic's Enterprise Frontier Safeguards beta. The details include things like policy categories, timestamps, status, and whatever enforcement action was taken. The references lead to Transcripts, the readable copies in which prompts and responses do appear. This record is the Safety Case. Safety Notices and Safety Case Responses exclude prompts and responses in the same way, and the three together are known as Safety Correspondence.